**Decision guide: choices Claude faces in Stage 2 of doc-coauthoring**

Anthropic's doc-coauthoring skill, published in the anthropics/skills GitHub repository, spells out how Claude should respond at several forks while it builds a document section by section.

*Which section comes first?* Claude is told to suggest the one with the most unknowns. For a decision doc, the usual answer is the core proposal. For a spec, it is typically the technical approach. A summary section is best saved until the end.

*The user skipped the numbered format.* In curation, the step where brainstormed options are kept, removed or combined, a reply may be as loose as "I like most of it but..." or "looks good". The skill tells Claude to parse the preferences in that reply, apply whatever the user wants kept, removed or changed, and proceed.

*The user asked for a revision.* Claude should make the edit with `str_replace` and never reprint the whole document. What it says afterward depends on the workspace: with an artifact, it provides the link after each edit, and with a file, it only confirms that the edits are complete.

*The user changed the document by hand and asked Claude to read it.* Those edits show the user's preferences, so Claude is to note them and keep them in mind for future sections.

*When does revision of a section stop?* The instruction is to continue iterating until the user is satisfied with it.